A maker of hobby robot kits ships a help chat alongside its programming guide. Every kit is scripted in Python, yet the chat, which runs on Claude Sonnet 5.6 with no setup text at all, answers like a general-purpose assistant that has no idea who its audience is.

Giving Claude a role solves this with very little text. A role is a statement of who Claude is acting as, placed in the system prompt, which a Claude API request carries separately from the user's messages. On current Claude models (Claude 4.6 and later, and Claude Haiku 4.5), a role focuses Claude's behavior and tone on the use case, and even one sentence makes a difference:

```text
You are a helpful coding assistant specializing in Python.
```

The kit maker can start with that line or tailor it, for example by naming beginners who program small robots as the people being helped.